An owner using Anthropic's small-business plugin is asked about Canva branding only once. On the first delivery to Canva, the skill calls `list-brand-kits` and lets the owner pick a kit or decline to use one. Subsequent deliveries skip the question and supply the saved id through `brand_kit_id`. The saved name and id sit in the profile on a line called `Canva brand kit`.